The Meeting SDK Linux preflight runbook in the Zoom plugin (part of Anthropic's knowledge-work-plugins repository) arranges its checks in a numbered sequence. Five confirmation steps come first: the integration surface, the required credentials, the lifecycle order, event/state handling, and cleanup together with upgrade posture. After those come quick probes of init/auth, join/start and media controls, and then a fast decision tree that maps symptoms to likely causes.